**Decision guide: how far to take `/start` and `/update` in Claude Cowork**

The Productivity plugin gives Claude Cowork skills for inbox sweeps, daily rundowns, meeting prep and decision logs. Among them are `/start` for the morning briefing and `/update` for the evening wrap. The right next step depends on what you need.

**You want a quick start.** Use the two skills as shipped. They are already built to read your calendar and channels and rank what matters.

**The output doesn't follow your practices.** Treat the plugin skill as a starting point. Customize it with your own expertise, or save the work you've done as a skill of your own. A few minutes of conversation is enough, and it runs with your standards from then on:

```text
Make what we've done in this task so far into a skill, or edit the /start skill with my feedback.
```

**You want the briefing waiting when you sit down.** Create a scheduled task, which runs the customized skills on their own. Either open Scheduled in the sidebar or ask Claude:

```text
Set up a scheduled task: run /start every weekday at 8:00am and /update every weekday at 6:00pm, both writing to Daily/<today>.md.
```

In this example the task runs against Calendar, Slack and Gmail and appends both outputs to that day's file in the `Daily` folder.

**Your team needs the same routine.** Share the customized skills. They carry your channel list, priority rules and tone, so any teammate can begin and finish the day with the same one-page rhythm.